**Q: My Zoom Meeting SDK web embed is broken and I don't even know where to begin. Is there a sensible order to check things in?**

Yes. The partner-built Zoom plugin in Anthropic's knowledge-work-plugins GitHub repository (`partner-built/zoom-plugin`) includes a troubleshooting guide for the Zoom Meeting SDK for Web, and it opens with a five-step diagnostic workflow:

1. Check the browser console for errors.
2. Verify that the signature is valid and has not expired.
3. Check the COOP/COEP headers (`Cross-Origin-Opener-Policy` and `Cross-Origin-Embedder-Policy`), which matter for HD features.
4. Verify that your SDK version is supported.
5. Test in Chrome or Edge first, because the guide calls them the most compatible browsers.